A data analyst named Tomás is tired of approving every new file Claude Code creates in his `docs` folder. Since creating files is done by the Write tool, he added `Write(docs/**)` to his allow list, and a similar path rule for notebook changes. The prompts kept coming.

Claude Code doesn't match path rules written for `Write`, `NotebookEdit` or the legacy `MultiEdit` tool against edits, unless the path is `*`. File changes are checked against `Edit(path)` rules, which apply to all built-in tools that edit files. Whichever of those three tools Tomás has in mind, the rule should name `Edit`:

```json
{
  "permissions": {
    "allow": ["Edit(docs/**)"]
  }
}
```

The substitution is the same for deny and ask rules: put `Edit(docs/**)` wherever he would have written `Write(docs/**)`.